**Auto mode when its safety check can't run**

Auto mode in Claude Code has a safety check, and sometimes that check can't run. Version 2.1.339 (December 7, 2026) changed what happens then: auto mode began asking you in more cases instead of refusing. The change covered two kinds of decisions. One is actions, and the other is new hosts that sandboxed commands try to reach.